**What edge cases should my code handle if I let the SDK resume turns automatically? I'd assumed it always hands back a finished answer.**

It doesn't always. With automatic resuming for Resumable Messages (beta, header `resumption-2026-10-08`), the Claude SDK continues paused turns using their tokens, but two outcomes need handling.

First, a turn may reach your limit or come back with no token. The SDK then returns the turn as it stands. An incomplete block appears in `incomplete_content`, and `content` can be empty, so don't read its first element without checking.

Second, one of the resuming requests may fail. The call returns that request's error and gives you no token, which leaves nothing to resume from. Start the turn again.